**Why won't the Verification Portal let me link my AWS account for Claude user profiles? Another team at my company linked it to their organization earlier.**

That earlier link is the cause. The Verification Portal refuses any account or project that is already linked to a different organization. The rule covers AWS accounts that send user profile IDs to Amazon Bedrock and Google Cloud projects that send them to Claude Models on Google Cloud (Google managed). A link connects the account or project to the Anthropic organization that creates your user profiles, whose IDs attribute requests to your end customers. You can't remove the existing link yourself, so contact your Anthropic account team if the AWS account belongs with your organization.